The Claude Enterprise Analytics API gives an organization programmatic access to its analytics data. It returns engagement, usage, and cost reports broken down per user, and those reports span Claude surfaces, with Claude Code among them. The API belongs to the Enterprise plan. Organizations on the Teams plan can't use it.